`handleWebhook`, the Express skeleton in the Zoom plugin's orchestration guide for Claude, handles regular Zoom webhook events (those other than URL validation) in two ways. If `verifyZoomSignature` fails, it answers HTTP 401 with `invalid_signature`. Otherwise it passes the event body to `enqueue`, a durable queue write, and then answers HTTP 200 with `ok`.

```ts
if (!verifyZoomSignature(req, secret)) {
  return res.status(401).send('invalid_signature');
}

await enqueue(req.body); // durable queue write
return res.status(200).send('ok');
```